**Q: To keep things simple, I plan to create one GitHub token for the whole team and paste it into `headers` for Claude Desktop's remote GitHub connector. Any problem with that?**

There are two. The `headers` object of a `managedMcpServers` entry is for values that aren't secret, so the token must not go there. And if users share one token, every session acts as that one identity.

In Claude Desktop on third-party inference, deliver the token through `headersHelper`, the path to an executable that supplies request headers. Have it fetch a per-user fine-grained token from your secrets manager and print this to stdout, with the real token in place of `GITHUB_PAT`:

```json
{"Authorization": "Bearer GITHUB_PAT"}
```

To avoid issuing tokens at all, use the local GitHub connector instead.